**Tier tables and headings on the Word path**

On its Word path, where a renderer builds Word documents from `differentiation.json`, the `k12-lesson-differentiation` skill puts parallel tier content in one `table` block. Rows are phases or features, columns are tiers, and each cell holds about 25 words or fewer. Section titles are written as `h2` or `h3` heading blocks and not as bold paragraphs. A scaffold prompt's short, student-friendly subheading is an `h3` on its own line.